A Ruby script that writes alt text for a stock-photo library starts a warm-up call to Claude on a background thread, then splits itself into several child processes to go faster. The developer asks whether the one client object survives both kinds of parallelism.

The Anthropic Ruby SDK treats the two cases differently. An `Anthropic::Client` instance is threadsafe, so several threads can use the same instance. Forking, which means copying the running process into child processes, has a condition attached: the client is fork-safe only when there are no in-flight HTTP requests, that is, no requests that have been sent and not yet completed.

In this script the warm-up call may still be running when the fork happens, which breaks the condition. The developer reorders the steps so that the call finishes first and the process forks while the client is idle.